**`CreateMessageResult` after MCP SEP-1577**

`CreateMessageResult` is what a Model Context Protocol (MCP) client returns for `sampling/createMessage`. SEP-1577 updated three fields: `content` may be one assistant content block or an array, `role` is fixed to `"assistant"`, and the optional `stopReason` gained four named values while still accepting any string. `AssistantMessageContent` covers text, image, audio and `ToolUseContent` blocks. The proposal was created 2025-09-30 and is a Final historical record; the current specification is authoritative.

```typescript
interface CreateMessageResult {
  _meta?: { [key: string]: unknown };
  content: AssistantMessageContent | AssistantMessageContent[]
  role: "assistant";
  stopReason?: "endTurn" | "stopSequence" | "toolUse" | "maxToken" | string
  [key: string]: unknown;
}
```